# Three S&P Global Tools Compared in the funding-digest Skill

The funding-digest skill ("Weekly Deal Flow Digest") turns S&P Global Capital IQ data into a single PowerPoint slide on recent funding rounds and notable capital markets activity in a user's watched sectors or companies. It belongs to the partner-built S&P Global plugin in Anthropic's anthropics/financial-services repository. Its Rules 0, 1 and 3 give three data tools different jobs.

| Tool | Job | The skill's assessment |
|---|---|---|
| `get_info_from_identifiers` | Validates company identifiers before any funding call | Cheapest and most reliable way to catch problems early; handles large batches well |
| `get_rounds_of_funding_from_identifiers` | Primary data source, giving detailed rounds | An empty result for a company expected to have data needs a fallback |
| `get_funding_summary_from_identifiers` | Quick aggregate checks only (total raised, round count) | Faster but less reliable |

**The validator runs first.** Under Rule 0, all candidate companies go into a single `get_info_from_identifiers` call, and the response is checked for whether each one resolved and what its `status` field says. The skill credits this step with preventing the majority of empty-result issues.

**The rounds tool outranks the summary tool.** Rule 3 warns that the summary tool can return errors or incomplete data even when detailed rounds exist. When its figures seem low, they should be verified against the rounds tool.

**The rounds tool also gets checked.** Rule 1 says that when it returns nothing for a company that should have data, the query is retried with the legal entity name or `company_id`. If Rule 0 was skipped, `get_info_from_identifiers` is called at that point. A second empty response means the company may be too early-stage or not yet indexed.